Picking Claude's words out of a tool-using conversation in Ruby takes a class test on each block of `message.content`, and the class to match is `Anthropic::Beta::BetaTextBlock`. Those messages are produced by the Claude API's beta tool runner. It expects a model constant, a token limit, the opening messages and objects created with `.new` from `Anthropic::BaseTool` subclasses such as `GetWeather` and `CalculateSum`, all handed to `tool_runner`.

```ruby
runner = client.beta.messages.tool_runner(
  model: Anthropic::Model::CLAUDE_OPUS_5_6,
  max_tokens: 1024,
  tools: [GetWeather.new, CalculateSum.new],
  messages: [{role: "user", content: "What's the weather like in Paris?"}]
)

runner.each_message do |message|
  message.content.each do |block|
    puts block.text if block.is_a?(Anthropic::Beta::BetaTextBlock)
  end
end
```